# Checklist: breaking changes in Claude for Government 2026.11.24.1 and 2026.12.02.1

Four changes in these two releases were marked as breaking. Each entry says who was affected and what to do.

**1. Log collection (2026.11.24.1).** The old Compliance API address of Claude for Government Web began answering with a `410` error where it had returned an empty list of events.
*Action:* point any SIEM or log tool that still calls it at the current Compliance API, using a new key.

**2. Claude Code updates, where the Config page has a Claude Code section (2026.11.24.1).** **Block automatic updates** started covering the Claude Code command-line tool. Where it is on, these commands install nothing:

```bash
claude update
claude install
```

*Action:* distribute new versions with a package manager.

**3. Claude Code behavior, where the Config page has no Claude Code section (2026.11.24.1).** After sign-in, the command-line tool stopped contacting `api.anthropic.com` before fetching a web page. It also stopped running helper commands such as `proxyAuthHelper`, and it began ignoring keys such as `permissions.defaultMode`, `modelPicker`, and `policyHelper` in devices' managed settings.
*Action:* check whether your devices' managed settings depend on those helpers or keys.

**4. Skill uploads (2026.12.02.1).** The **Plugins** card had accepted single-skill uploads, from a `.skill` file or a zip of the skill's folder, since 2026.11.24.1. It became stricter, refusing files with more kinds of invisible text and files with a carriage return that has no line feed after it, as in old Mac line endings. Skills already added stayed as they were.
*Action:* clean such files before a new upload.

For items 2 and 3, start by looking at each organization's **Config** page, because the presence of a **Claude Code** section decides which one applies.